`sql-expert` is an agent in the Allium plugin for Claude that writes, debugs or optimizes SQL against Allium's blockchain data. The plugin's marketplace listing says to trigger it for anything beyond a single-table lookup. Its examples include joins, CTEs (common table expressions), window functions, multi-chain logic and USD pricing.